When testers mistake a product for Anthropic's

During usability sessions for a document-drafting desktop app, three testers ask whether the app is made by Anthropic. It is made by a small independent company on top of Claude Managed Agents, a beta feature of Claude Platform. The company's logo appears only on the About screen, while Claude's name fills the window title and home view.

That confusion points to a branding problem. A partner's product built on Claude Managed Agents should maintain its own branding, and it should not appear to be Claude Code, Claude Cowork, or any other Anthropic product. The rule reaches beyond the two named products to anything Anthropic makes.

The company can put its own name and logo in the title and home view, and limit references to allowed forms such as "Claude Agent". Dropping the Claude references is also possible, because Claude branding is optional.